**Q: I assume a bulk edit through the Summ connector is permanent, so if the assistant changes a pile of transactions the wrong way I'm stuck with it?**

You wouldn't be stuck. The Summ connector, which gives an AI assistant direct access to an account at the crypto tax service Summ, supports bulk editing of transactions and pairs it with a way back. Its Claude marketplace listing describes the feature this way: "Bulk edit transactions, with an undo path if a change doesn't land the way you expected." The connector's listed tools include `bulk_edit_transactions`, alongside `edit_transaction`.